Halfway through comparing supplier quotes in his browser, a restaurant owner has to leave for the kitchen, and he wants to finish the job later from his phone without explaining everything again. Since Anthropic's August 12, 2026 announcement, the side panel of Claude in Chrome runs as a Claude Cowork session, and that changes three things for him. His conversations in the panel are saved to his history. The skills and connectors he has set up work inside the browser too. And a task he starts in a tab can be finished in the Claude desktop, web, or mobile app. He can open the mobile app that evening, find the saved conversation, and carry the comparison through to the end.